**We're near the cap on Anthropic organization webhook endpoints. If I disable the old ones, does that free up room?**

It doesn't. The limit for organization webhooks (beta, Claude API) is 32 endpoints per organization, and an endpoint whose `state` is `disabled` is counted just like an enabled one. An organization with 20 enabled and 12 disabled endpoints is already at the maximum.

When tallying your usage, list the endpoints under `/v1/organizations/webhooks` in the Admin API and count all of them regardless of state. One endpoint can list several event types in `enabled_events`, so you don't need a separate endpoint for each type.